Where an eval came from determines how much checking it has had. If it was created outside the `/claude-api build-eval` flow, its test cases, its runner and its grader have not received that flow's audit checks, so all three should be audited before a Claude-powered app is tuned against it. Passing the short set of checks that gate the first round is not equivalent, since those are only the must-pass portion. `/claude-api hillclimb` runs the complete eval audit as part of confirming the eval.